**Path safety in Claude Code command hooks**

Path safety is a security practice in Anthropic's hook-development skill. It recommends that a command hook read `.tool_input.file_path` with `jq` from its stdin JSON (held in `$input`) and deny paths containing `..` or `.env`.

```bash
file_path=$(echo "$input" | jq -r '.tool_input.file_path')

# Deny path traversal
if [[ "$file_path" == *".."* ]]; then
  echo '{"decision": "deny", "reason": "Path traversal detected"}' >&2
  exit 2
fi

# Deny sensitive files
if [[ "$file_path" == *".env"* ]]; then
  echo '{"decision": "deny", "reason": "Sensitive file"}' >&2
  exit 2
fi
```

Complete examples are in `examples/validate-write.sh` and `examples/validate-bash.sh`.